Triggering accuracy and isolation behavior are two of the dimensions used to evaluate Agent Skills for Claude before deployment. Triggering accuracy measures whether a Skill activates for the right queries and remains inactive for unrelated ones. A Skill fails it, for instance, by firing on every mention of a spreadsheet, even when the user only wants to discuss data. Isolation behavior measures whether the Skill works correctly on its own, and a typical failure is a reference to files that do not exist in the Skill's directory.